Delivery of a `failed` result, the `tool_result` that ends an async tool call early on the Claude Messages API, follows one of two paths. If the application has stopped work on the conversation, it adds the block to `messages` and makes no request; the result takes effect whenever the conversation is next sent. If the conversation goes on and a single call should end, the block travels in the next request. One exception needs care: when the last response has a server tool call or an MCP connector call with no result, the separate rules for requests with server tools apply.